When a site's clicks or impressions from Google Search fall, the factors worth examining include changes after a migration, demand, rankings, click-through rate (CTR) and coverage changes. The Claude marketplace plugin Google Search Console – Automations.app includes a read-only skill that investigates such a decline across those factors, and that skill is named `gsc-click-drop-diagnosis`.